The job-post-builder offer letter template, from Anthropic's Small Business plugin, opens with the company letterhead, the date, the candidate's address and a greeting. Six headed parts follow in a fixed order: Position Details, Compensation, Benefits, Conditions of Employment, Employment At-Will and Acceptance. After those comes the hiring manager's sign-off. The letter finishes with an acceptance block for the candidate, which has room for a signature, a date and the printed name.